**When to use the Meeting ID or the UUID**

The Meeting ID, Zoom's numeric meeting identifier, is the one to use in the Zoom REST API when getting a scheduled meeting. The UUID, which marks one specific meeting instance, serves the other cases listed in the Zoom Plugin's API Architecture reference:

| Use Case | Use |
|---|---|
| Get a scheduled meeting | Meeting ID |
| Get a past meeting instance | UUID |
| Get recordings for a specific session | UUID |
| Report on a specific occurrence | UUID |